**Q: Is there a worked JavaScript example of the polling loop for Zoom's device flow?**

The zoom-oauth skill in the Zoom plugin (anthropics/knowledge-work-plugins) includes one, `pollForToken(deviceCode, interval)`. Each pass sleeps `interval * 1000` milliseconds, then posts to Zoom's token endpoint with axios. On failure it reads `error.response?.data?.error`: `authorization_pending` continues the loop, `slow_down` adds 5 to the interval, and anything else, such as `expired_token` or `access_denied`, is thrown.

```javascript
async function pollForToken(deviceCode, interval) {
  while (true) {
    await sleep(interval * 1000);
    
    try {
      const response = await axios.post(
        `https://zoom.us/oauth/token?grant_type=urn:ietf:params:oauth:grant-type:device_code&device_code=${deviceCode}`,
        null,
        { headers: { 'Authorization': `Basic ${credentials}` } }
      );
      return response.data; // Success - got tokens
    } catch (error) {
      const err = error.response?.data?.error;
      if (err === 'authorization_pending') continue;
      if (err === 'slow_down') { interval += 5; continue; }
      throw error; // expired_token or access_denied
    }
  }
}
```